Tool access is a setting in Claude chats that controls when and how connectors are loaded into a conversation. Connectors are the services a user has connected to Claude. Managing how they load helps Claude work more accurately and efficiently, and the benefit is greatest for people who have added 10 or more connectors. All users can reach the setting on Claude, Cowork, Claude Desktop, and Claude Mobile (iOS and Android).